An entity that brings patent litigation claiming that a claude-tag-plugins Contribution, or the Anthropic product it was contributed to, constitutes direct or contributory patent infringement loses the patent licenses it was granted under the contributor agreement for that Contribution or product. Cross-claims and counterclaims in a lawsuit count as such litigation, and the licenses end on the filing date. This rule belongs to Section 3, Grant of Patent License, of the Individual Contributor License Agreement v2.2.